**Capacity planning question. We send a lot of Messages API traffic, so should I size our log storage for one Access Transparency event per request?**

No. Access Transparency events track human access, so they don't follow your request count. Model serving, safety classifiers and abuse-detection pipelines handle your content as part of normal operation, and none of them generates an `anthropic_access` event. Anthropic's automated safety systems work inside a secured pipeline that has no interactive human access. An `anthropic_access` activity is written when an Anthropic employee views your covered content. There is a single exception on the automated side: automated processing can initiate a preservation, which produces a `cmek_preserve` record (CMEK stands for customer-managed encryption key). Your log handling should expect that event type as well.